**Picking up a Claude Code cloud session on your own machine**

Someone who started a Claude Code task in the cloud and runs `--resume` to find it will not see it, because `--resume` draws only on the local conversation history of that machine. Continuing a cloud session in the terminal takes a different flag, used while authenticated to the claude.ai account that the session belongs to. To choose from a list, run `claude --teleport`. If you already know which session you want, skip the picker:

```bash
claude --teleport <session-id>
```